**`group` and `role` pairs in an issuer entry**

A `roles` item has two keys, `group` and `role`, and tells a self-hosted Claude Managed Agents server which role the members of an identity provider group receive.

```yaml
roles:
  - group: cma-admins
    role: admin
  - group: "eng-*"
    role: developer
```

The first item names one group, and the second uses a pattern. Keep `admin` on exact group names. These sample items aren't safe with providers that sign tokens for all their customers under one issuer URL, such as Google and GitHub Actions, because outsiders can get a token for your audience.